Two codebases back a parking-garage assistant: a Python prototype and a Go production service. Both must let Claude reach space-availability tools on a remote MCP server, and the team wants to know what each has to send to switch that on.

The feature is the Claude API's MCP connector, through which Claude calls remote MCP tools from the Messages API. It is in beta, so requests use the beta namespace and the flag `mcp-client-2025-11-20`. In Python:

```python
client.beta.messages.create(
    model="claude-opus-5-6", max_tokens=1024,
    betas=["mcp-client-2025-11-20"],
    mcp_servers=[{"type": "url", "url": "https://example/sse", "name": "garage"}],
    tools=[{"type": "mcp_toolset", "mcp_server_name": "garage"}],
    messages=[{"role": "user", "content": "Are there free spaces on level 3?"}],
)
```

The Go SDK expresses the same flag as a typed constant, `anthropic.AnthropicBetaMCPClient2025_11_20`. An older Go constant ending in `2025_04_04` is deprecated, so the production service should use the `2025_11_20` one.